The business-pulse skill in Anthropic's Small Business plugin describes its Monday and Friday scheduled presets as "Same skill, different framing," and insists that the two are genuinely different documents. Monday should lead with the week's commitments and the single most important thing to act on. Friday should lead with what actually happened against what was expected.